When Claude Code fails to connect to a hosted Model Context Protocol (MCP) server over HTTP, confirm that your machine can reach the server's URL at all. A request made from the terminal, outside Claude Code, answers that question. The tool is curl with the `-I` flag, as in `curl -I https://mcp.sentry.dev/mcp`. PowerShell users should call the binary by the name `curl.exe`, since plain `curl` goes to the `Invoke-WebRequest` alias:

```powershell
curl.exe -I https://mcp.sentry.dev/mcp
```